**Finding early warning signs for a single causal link**

To learn what usually breaks one step in a program's logic, and which early signal shows whether the step is holding, single out that link. For a youth mentoring program, the prompt might read: "Focus on the link between contact hours and stronger school connection. What would have to be true for that to hold, and what would the early warning signs be if it isn't?" Clicking the matching arrow in Claude's theory-of-change diagram in chat is the other route, and Claude also states the assumption itself.